Timing tells an applicant whether Anthropic turned an application down or never received it. If an eligibility message replaces **In review** straight after submitting, the Verification Portal sent nothing, so there is no decision to wait for. If the application was reviewed without approval, or the company's approval ended, the page carries a decision status instead. For Enterprise Frontier Safeguards (EFS, in beta) applications from companies that use Claude through a vendor, that status reads **Not eligible yet**.